Showing a count of tool calls next to the spinner in Claude Code can be split between two handlers: one tallies the calls and the other draws the number. The data passes between them through variables in a file they have in common. This sharing is a property of a mod, the Claude Code plugin type whose JavaScript or TypeScript handler functions, called hooks, all share the variables in the mod's file.